**Lab Exercise: Inspecting Three Fable Generations with the Python SDK**

This exercise uses the Models API, which returns live details for a Claude model, to look at each served Fable version. Here `client` is a client object from the Anthropic Python SDK.

```python
for model_id in ["claude-fable-5", "claude-fable-5-1", "claude-fable-5-2"]:
    m = client.models.retrieve(model_id)
    print(m.id, m.display_name, m.max_input_tokens, m.max_tokens)
```

**Step 1: read the IDs.** Version dots appear as hyphens, so Fable 5.1 is `claude-fable-5-1`, in the way that Sonnet 4.6 is `claude-sonnet-4-6` and Haiku 4.5 is `claude-haiku-4-5`. The list is typed out from the model catalog on purpose. Do not generate IDs from that pattern, because an incorrect guess causes an API error.

**Step 2: place each generation.** Claude Fable 5 is the older version and Claude Fable 5.1 is the previous one. Both remain served. New work should prefer `claude-fable-5-2`.

**Step 3: consider Mythos.** The Mythos line has matching generations, `claude-mythos-5`, `claude-mythos-5-1` and `claude-mythos-5-2`. The last of these, meant by "mythos" or "mythos 5.2", is limited to verified organizations, and every other organization uses `claude-fable-5-2` in its place.

**Step 4: write down the preferred model for a new project.**
- Starting from `claude-fable-5-1`, the answer is `claude-fable-5-2`.
- Starting from `claude-mythos-5-1`, the answer is `claude-mythos-5-2`, provided the organization is verified.
- Starting from either `claude-fable-5` or `claude-mythos-5`, the answer is `claude-fable-5-2`.